**Sign-off checklist for an MCP tunnel installed by hand with Docker Compose**

Use this list to confirm each stage of the manual install of MCP tunnels on Claude Platform (research preview). The manual install is the path that runs without programmatic access. It has six stages, and they run in this order.

1. **Token and domain are exported.** Both come from the tunnel detail page in the Claude Console. The **Domain** has the form `abcd1234.tunnel.anthropic.com`. The token appears after you click the eye icon beside **Token**, and the copy icon copies it.

   ```bash
   export TUNNEL_DOMAIN=YOUR_TUNNEL_DOMAIN_HERE
   export TUNNEL_TOKEN='eyJ...'
   ```

2. **Directories and certificates exist.** You ran `mkdir -p mcp-tunnel/{data,config}` and used `openssl` to create two RSA 2048 pairs. One is a self-signed certificate authority (CA) in `data/ca.crt` and `data/ca.key`, named `CN=mcp-tunnel-ca` and valid for 3650 days. The other is a server certificate in `data/tls.crt` and `data/tls.key`, named `CN=${TUNNEL_DOMAIN}`, signed by that CA and valid for 90 days.

3. **The CA is registered.** Under **Certificates**, you clicked **Add certificate** and supplied `data/ca.crt`, either with **Choose file** (`.pem`, `.crt` and `.cer` are accepted) or by pasting what `cat data/ca.crt` prints. The **Needs certificate** badge next to the tunnel's name is gone.

4. **The proxy config is written.** `config/mcp-proxy.yaml` exists, and its `tls` block names `/data/tls.crt` and `/data/tls.key`, the server pair.

5. **The compose file is written.** `docker-compose.yaml` defines `cloudflared` and `mcp-proxy`. A sample MCP server can be appended as a third service.

6. **The stack is started.** You ran `docker compose up -d`.